On a Windows device, a shell command in a Code session of Claude Desktop on third-party (3P) can contact any host that the network permits, because the command runs without a sandbox. Linux machines behave the same way when Claude Code's sandbox dependencies are missing. Where a command does run in Claude Code's sandbox, its destinations are restricted to the hosts in the egress allowlist `allowedEgressHosts`, and it reaches none while that list is empty.